Just in case, the developer of a music theory tutor considers attaching a beta header from the first request of every lesson, worried that adding it later would wipe the cached history. The header matters because a first per-message effort change, which adjusts effort for one message, may send one.

Anthropic's October 21, 2026 test addressed this worry. A request that sent a beta header for the first time mid-conversation read everything the previous request had cached, in all 54 trials. Those covered 5,000-token conversations on Claude Fable 5.1, Claude Opus 5.5, Claude Sonnet 5.5, and Claude Haiku 5.5, and 100,000-token conversations on all but Claude Fable 5.1, all with one-word replies. A system message sent without a beta header also read the full prompt cache, in all 15 trials.

Under those conditions, the tutor can add the header only when a lesson first needs it.